**Custom connector passed validation before, fails after updating Claude Desktop in late September 2026. OAuth server unchanged. Why?**

If you run a third-party (3P) deployment, compare the issuer that your OAuth authorization server metadata declares with the URL of that metadata. Claude Desktop v2.7032.0 (2026-09-22) removed a temporary vendor-specific exception from custom connector validation. With the exception gone, authorization server metadata that declares an issuer not matching the metadata URL fails validation again. A connector that passed only because of that exception can therefore fail from v2.7032.0 even though nothing changed on the server. To pass this check, the declared issuer has to match the metadata URL.